Who signs an offer letter in DocuSign, and who gets a copy? The candidate signs, entered under Recipients with the role "Signer". A copy for the sender is optional, arranged by a CC entry only when the user wants one. Missing details are handled by asking: Claude requests the candidate's name and email when it lacks them, and checks with the user when the wish for a copy is unclear. These are steps in the DocuSign flow of job-post-builder, a skill in Anthropic's Small Business plugin.